**Interface specification: the activity panel of a research assistant**

This specification covers what the panel displays while Claude works. Claude may reason before it replies, and that reasoning is called thinking. The product has two back ends: direct Messages API calls and Claude Managed Agents sessions.

**State 1: Claude is thinking (Messages API).** The panel shows one short status line. Thinking titles are the feature for this.

**State 2: Claude is using tools (Messages API).** The status line shows progress updates, the short notes Claude writes between tool calls about what it learned and what comes next. The reasoning itself stays hidden in this state.

**State 3: the user opens "Show reasoning" (Messages API).** The panel displays a readable summary of the thinking. The request asks for one with the `display` key, which sits inside the `thinking` object:

```python
thinking={"type": "adaptive", "display": "summarized"}
```

With the Python SDK, the panel text comes from `block.thinking` for blocks whose `block.type` is `"thinking"`. The main answer comes from `block.text` for blocks of type `"text"`. The same summary helps developers debug a prompt.

*Timing constraint.* The summary can be streamed, but on Claude Opus 5.6 and Claude Sonnet 5.6 it arrives only once the reasoning has ended. Designers should not draw it as a live feed on those two models, and State 1 covers the wait.

**State 4: a Managed Agents session is thinking.** Thinking is always on here, and the agent definition has no `thinking` field in which to set `display`. The session emits an `agent.thinking` event, which carries no text, so the panel can show an indicator but has no words to take from the event. Depth of thinking is tuned by setting effort on the agent's model.